**Timeline: an MCP allowlist arrives mid-session under sec-default**

This illustrative sequence follows one Claude Code session in which the built-in sec-default mod is seated. The `tool.list` event builds the tool pool, and `user`-tier plugins are those a person installs.

1. **No allowlist yet.** A person's plugin has registered a tool, and the tool's entry names the plugin in `registeredBy`. The `tool.register` rule would not refuse it, so it is listed.
2. **Managed settings gain `allowedMcpServers`.** The `tool.register` rule would now refuse that plugin, so sec-default leaves the tool out. Any tool a `user`-tier hook adds to the answer is dropped too, even from a plugin the organization vouches for by its `enabledPlugins` id, since the answer does not say which hook added an entry. Organization plugins and built-ins keep their tools, and a server the person configured is not touched.
3. **A person's hook overruns its budget.** It is skipped, as a hook that crashes the worker would be, and sec-default still answers from outside the worker, possibly late. The turn waits 10 seconds, then continues with the answer that stood. Before the first answer lands, removals made through sec-default do not stand on that turn, and the plugin can repeat the delay at each raise.
4. **sec-default itself times out.** The engine answers without it for that turn and asks again on the next one. Managed deny rules hold throughout, as the engine applies them.
5. **The allowlist is removed.** The registered tool comes back.

Two variations change step 2. With no policy to read, or if the hook fails, every tool registered by a `user`-tier plugin is left out. An organization's own hook that writes an entry anew without `registeredBy`, or refuses the listing, keeps the tool from this rule.